`ListAutoPaging` is the method on `client.Messages.Batches` that enumerates Message Batches, Claude's asynchronous bundles of Messages API requests, in the Go SDK. Its arguments are a context and an `anthropic.MessageBatchListParams` value, and its result is an auto-paging iterator. The struct's `Limit` field is set through the `anthropic.Int(...)` helper, as in this call with a value of 20:

```go
iter := client.Messages.Batches.ListAutoPaging(ctx, anthropic.MessageBatchListParams{Limit: anthropic.Int(20)})
```